Describing the scene first, then stating the action or motion, then ending on "<aspect ratio> format." is the short prompt pattern that the QuickDesign skill gives for one of the QuickDesign CLI's video models. The middle part sets it apart from Seedance, since action and motion verbs are acceptable here. The template is written for Kling 3 Pro:

```
<scene description>. <action / motion verbs OK here, unlike Seedance>.
<aspect ratio> format.
```